**Q: I want a human sign-off step while Claude operates our in-house desktop automation. Does the TypeScript SDK give me a place to hook that in?**

It does, in beta. On October 7, 2026, TypeScript SDK 0.132.0 and Python SDK 1.12.0 added classes for the computer use tool and the browser use tool. You subclass one and write one method per tool against your own desktop or browser automation. The SDK runs the tool loop and runs your approval callback, which is where a sign-off step belongs. For the browser, it also runs the URL and file policies you set. The automation itself stays yours: the methods you write connect the class to it.